# Effort defaults and effort caps in Claude Enterprise custom roles

Two different settings govern effort for members of a custom role on a Claude Enterprise plan. A *default effort level* is where a new conversation starts. An *effort cap* is the highest level that a member can select for a given model.

A custom role may carry its own default effort level, which applies to new conversations on the role's default model. An administrator either picks a specific level or selects "Use Anthropic's recommended default effort." The second option is Anthropic's recommended effort level for the default model, and it updates automatically when recommendations change. The specific levels on offer vary by model, and for some models effort level settings aren't supported at all.

Caps exist at two levels, and the organization's cap is the outer boundary. A role can set an effort cap for a model, but never one higher than the organization's cap for that model. Choosing a default model for the role doesn't lift the role's cap: if the role has a cap for that model, it continues to apply.

The organization's cap also bounds the role's default effort, which can't be higher than the organization's effort cap for the default model. When the cap is lowered below the role's current default effort, the default is lowered to match it.

Within these limits, members can change the effort level for any conversation. If the default effort is higher than a cap that applies to a member, that member's conversations start at the highest level they're allowed.